# Worked Example: One Demanding Task, Fifty Attempts

In Claude Academy's AI fluency framework, the skills lever means someone's ability to complete complex tasks with AI. Its measure is task success: how often the task comes out right. The tutorial "Building AI-fluent organizations" illustrates this by following one team through fifty attempts at a single demanding task.

## First climb

The team makes two changes. It refines the language of its prompt, and it adds a skill so that output formatting runs reliably. Here "a skill" is something the team adds to handle a repeatable task, which is a narrower meaning than the name of the lever. Success goes up.

## Second climb

Next the team adds a rubric so the AI checks its own work. It also adds adversarial checks for extra validation. Success rises again.

## What the example shows

Using more tools and strategies brings higher task success. For an individual, the pattern is the same: results improve as the person learns to manage context, to use skills for repeatable tasks, and to automate the right things. The four moves in this example are not a required curriculum, since no fixed list of skills exists. The goal is the fixed part: the task succeeds.

This differs from early AI fluency work, which catalogued observable conversation behaviors like identifying the audience or clarifying the goal. A coach can still offer those to a beginner. As a measure at scale they have lost their effectiveness, since gains in model intelligence let AI handle some of them without the user.